**Printing a Managed Agents cost in dollars**

A cost report that looks a hundred times too large has probably skipped the unit conversion. Managed Agents (beta API) reports list-rate token cost in cents and encodes the whole number as a string. Converting it to a float and dividing by 100 yields dollars. The value in question is the `amount` on `usage.list_cost`, shown here with the Python SDK:

```python
usage = client.beta.sessions.retrieve(session_id, betas=BETAS).usage
print(f"${float(usage.list_cost.amount) / 100:.2f}")
```